**Outside counsel as a prerequisite of `employment-legal`**

The `employment-legal` plugin in Anthropic's anthropics/claude-for-legal repository lists outside counsel among its prerequisites, alongside a persistent data path and legal research access. Its README states the condition this way: "No country-specific or jurisdiction-specific legal advice is produced without outside counsel engagement on any close call or new jurisdiction."